# Decision guide: which organizations fit under Claude centralized management?

Centralized management is a beta for Claude Enterprise plans. It is built around a parent organization, which represents a company's commercial relationship with Anthropic and holds its identity providers, domain verification and, where applicable, its Business Associate Agreement (BAA). Individual Claude organizations under the parent are child organizations. A Claude Enterprise organization, a Team plan and a Claude Platform organization bought directly from Anthropic are all examples.

## Question 1: Can the parent enroll at all?

Two kinds of parent are excluded:

- one that has a HIPAA-enabled child organization
- one whose child organizations are all Team plans

## Question 2: How does each organization get under the parent?

Parent owners and admins invite existing organizations from the Organizations page at admin.claude.com. The route depends on the organization.

| Organization | Route |
|---|---|
| Team plan on a verified domain | Self-serve invite |
| Claude Platform organization on a verified domain | Self-serve invite |
| Claude Enterprise organization | Contact the account team |
| Claude Platform organization bought through the AWS or Azure marketplace | Can't join a parent during the beta |
| A child organization that doesn't exist yet | Created through the account team, with no self-serve option during the beta |

For a Claude Platform organization, the purchase channel decides the answer. One bought directly from Anthropic can be a child, while one from either of those cloud marketplaces can't.

## Question 3: Is billing the reason for enrolling?

If so, the beta doesn't address it. Invoicing stays as it was when a parent organization enrolls.